**Why lowering the token cap may not shorten Claude's replies**

A developer who reduces the per-turn output ceiling on a Claude API request, hoping for more concise answers, may find the model writing just as it did before until it hits the ceiling. The model is never shown that number, so it has nothing to pace itself against. The API simply enforces it as a hard limit on tokens emitted in that turn. This ceiling is the `max_tokens` parameter.